# Troubleshooting: settings missing on Claude Desktop devices that use a bootstrap server

A bootstrap server is an organization's own HTTPS endpoint that hands Claude Desktop its managed configuration. The entries below cover settings that fail to apply.

## A value in the MDM profile has no effect

*Cause:* Once a bootstrap response exists, that response is the effective configuration. The mobile device management (MDM) profile provides the trust anchor (`bootstrapUrl`, optional `bootstrapOidc` or `bootstrapHeaders`/`bootstrapHeadersHelper`, and the `bootstrapEnabled` opt-out), but the app does not read MDM for keys the server is permitted to set. Leaving such a key out of the response makes it unset; the MDM value does not fill the gap.

*Fix:* Put the key in the response. If `allowedEgressHosts` was set only in the profile, the server needs to return it:

```json
{
  "inferenceProvider": "gateway",
  "inferenceGatewayBaseUrl": "https://YOUR_GATEWAY_HOST",
  "inferenceGatewayAuthScheme": "bearer",
  "allowedEgressHosts": ["pypi.org", "registry.npmjs.org"]
}
```

## A key in the response is ignored

*Cause:* After its launch-time `GET <bootstrapUrl>` (sent with `Authorization: Bearer <token>` or the configured request headers), the app validates every returned key against the response schema and drops whatever it doesn't recognize.

*Fix:* Compare the key with the managed-configuration key names, which the response must use exactly.

## One device has stopped calling the server

*Possible cause:* The user signed in to an organization that uses the Enterprise Admin Console and moved the device to that organization's configuration. Any such organization makes this possible, even when the MDM profile carries the bootstrap keys, and the app ceases to contact the bootstrap server afterward.

*Prevention:* In the MDM profile itself, restrict the device to Claude Desktop on 3P, the third-party deployment mode.